Claude Cowork can create a formatted PowerPoint slide that is ready for a board meeting, holding the chart, the key numbers and talking-point bullets, and save it to a folder the user names. A prompt for this might read: "Create a single PowerPoint slide with the chart, the key numbers, and three bullet points I can use as talking points. Save it to my board-prep folder."